**Q: How do I tell which action Claude wants now? Every computer use call used to be named "computer".**

On `computer_toolset_20260801`, each action is its own member tool, so the block's `name` is the action and a new `toolset_name` field marks it as a computer call:

```json
{
  "type": "tool_use",
  "id": "toolu_01A9r5kQm2LxWc7vT3nZ4bJs",
  "name": "left_click",
  "toolset_name": "computer",
  "input": { "coordinate": [500, 300] }
}
```

The earlier `computer_20251124` tool sent `"name": "computer"` and put `"action": "left_click"` inside `input`. That `action` field no longer appears in member inputs, so route on `name` together with `toolset_name`. Everything else in `input`, such as `coordinate`, is unchanged.

While you're editing the handler, make the loop walk through all `tool_use` blocks in a response. Claude often sends several in one turn, and reading only the first misses the rest.